**Q: Alert fires at 3am, nobody's around, and Claude can't reach the data. Then what?**

A: When its agent connectors (the admin-configured connections that give Claude tool access) don't reach the data it needs, the claude-tag-oncall plugin has Claude try once to raise the current oncall and the person most recently active in the Slack channel. During the workday that person can be raised anytime. Outside roughly 8am–6pm local, which covers 3am, it is only someone active within the last hour. If nobody answers, Claude keeps investigating read-only, from the alert's payload and whatever its connectors reach, rather than stalling. Beyond that one attempt, the only @-mentions allowed are the urgent-group and needs-a-decision exceptions.